Jun teaches a programming bootcamp and runs a Claude Agent SDK agent that reviews student projects on a shared Linux server. He doesn't want the agent browsing other people's folders or seeing the server's other running programs.

A container, such as one run with Docker, addresses this. Containers provide isolation through Linux namespaces, so each container gets its own view of the filesystem, the process tree and the network stack. The agent application runs inside the container, and the same holds for Claude Code. Jun should keep two limits in mind. A container still shares the host kernel, so a kernel vulnerability could allow an escape. The strength of container isolation also depends on the setup, so he needs to configure it deliberately, for example by mounting only the project under review.